Priya runs a small catering business and remembers an annoyance from the autumn of 2026. Her bookkeeper had shared some work from Claude by sending an invitation to the business's orders mailbox, and Priya couldn't accept it from her own login. She asks whether she did something wrong.

She made no mistake. Before the change that the Claude changelog announced on December 10, 2026, accepting an artifact invite required a Claude account with the invited email address. Priya's account used another address, so it didn't qualify.

That requirement has been lifted for invites to artifacts whose owner is on a Pro, Max, or Ultra plan. If her bookkeeper is on one of those plans, Priya can now open the invite while signed in to her existing Claude account and accept it. Company domain restrictions still apply.